**Type Safety in a v1 TypeScript MCP Server**

The mcp-builder skill in Anthropic's anthropics/skills repository includes a Node/TypeScript MCP Server Implementation Guide. It covers v1 of the TypeScript SDK, `@modelcontextprotocol/sdk`, and is meant only for projects that already depend on v1; new servers should follow the v2 guide. The guide ends with a quality checklist, and several of its items govern how types are used.

Two items set the foundation. Every data structure in the server should have a TypeScript interface defined for it, and strict TypeScript should be enabled in tsconfig.json.

The checklist then rules out the `any` type. Where a developer might reach for `any`, the guide asks for `unknown` or a proper type instead. Asynchronous code gets its own rule: all async functions must declare an explicit `Promise<T>` return type.

Error handling follows the same approach. A type guard is a check that establishes what kind of value the code is holding before the code relies on it. The checklist wants errors handled with proper type guards and names two examples, `axios.isAxiosError` and `z.ZodError`. The second belongs to Zod, the schema library that the SDK integrates for runtime input validation.

Three items from the code quality group extend these rules across the whole server. Return types should be consistent across similar operations. Common functionality should be extracted into reusable functions. All network operations should handle timeouts and connection errors gracefully.